`serverToolUses` is a field that Claude Code 2.1.290 added to the result of a mod's `turn.step` hook. Claude Code is Anthropic's agentic coding tool, and mods extend it by registering hooks. The field lists the tool calls that the API ran itself, which the changelog identifies as the advisor. Each entry in the list carries five pieces of information: the call's id, its name, its input, its start and its end.